An equity risk premium of 5.0-6.0%, multiplied by beta and added to the risk-free rate, yields the cost of equity under CAPM, the capital asset pricing model. For the other two inputs, beta is taken from five years of monthly data for the stock versus a market index, and the risk-free rate is whatever the 10-year Treasury currently yields. These choices are specified by dcf-model, Anthropic's discounted cash flow skill in the model-builder plugin of the financial-services GitHub repository, which labels the 5.0-6.0% premium "market standard."